**Q: We have Gusto's own time tracking plus a third-party tool. I assume `list_time_records` returns records from both?**

It does not. The connector notes in Anthropic's small-business plugin say that a company with both kinds gets only the third-party records back. The call takes the period's start and end dates, and the notes say to read the `source` field before any other field, because it decides what the response contains: `native` gives `shifts`, `third_party` gives `timesheets`, and `none` gives neither. One more detail applies to contractors, whose clock times come back null unless an admin entered them.